**Q: So a claude-for-manufacturing NCR needs a named approver and an approval time before it moves on to root cause work, right?**

Right. The plugin's nonconformance report (NCR) contract covers approval under rule 8 of the rules shared by all its handoff contracts. Every NCR has a required `approval_state`, which is `draft`, `approved` or `rejected`. Two more fields may be null but are required to proceed down the chain: `approved_by`, a string, and `approved_at`, a timestamp with zone. The NCR is emitted by the `ncr-writeup` skill and consumed by `root-cause-capa`, so both values must be filled in before it goes further.